Context that should hold at the system level from the current turn onward has a dedicated event in the Claude Managed Agents beta. Sending `system.message` appends that privileged context, and it then covers the accompanying turn plus every later one. Whether the event goes through depends on the primary model. Not every model accepts it, and on one that does not, the API refuses the event and answers with `model_does_not_support_mid_conversation_system`.